**A pairing conversation: "What can this key reach?"**

Priya and Tomas work in a Claude Console organization that has Enterprise Frontier Safeguards and is linked to a Claude Enterprise parent. The parent's Compliance API is off.

**Tomas:** I found our key on the Admin keys page, `platform.claude.com/keys/admin-keys`, but I can't see where its scopes were picked.

**Priya:** Console Admin API keys have no selectable scopes. You list and delete them on that page. The **Scopes** column you're thinking of belongs to Compliance Access Keys, in the **Keys** section of the claude.ai API settings page, which is **API** under **Organization settings**. Those keys are deleted there too.

**Tomas:** Then how do I learn what ours carries?

**Priya:** An error tells you. A call that goes past the key's scopes comes back as a 403 with type `permission_error` and a message like this:

```
Missing required scopes. Got: ['read:compliance_activities'] Needed one of: ['read:compliance_user_data', 'read:org_audit']
```

`Got` is what the key holds, and `Needed one of` is what the endpoint accepts. On the delete endpoints, the second label is `Needed`.

**Tomas:** So scopes are the only limit?

**Priya:** No. While the parent's Compliance API stays off, just four groups of endpoints work for us. The Activity Feed, with Access Transparency events, is at `GET /v1/compliance/activities`. The Transparency log is under `/v1/compliance/transparency_log/`. Safety Cases and Safety Notices are under `/v1/compliance/review/cases` and `/v1/compliance/review/notices`. Flagged messages are at `GET /v1/compliance/review/items/{item_id}`, and reading one takes an access token instead of a key.

**Tomas:** With any credential that has the scopes?

**Priya:** Only with one restricted to our organization.